**I need to see which connectors a subagent called while Claude worked in the cloud. Where should I look, and is that record complete?**

Read the remote session transcript, and expect two limits. A subagent is an agent to which Claude delegates part of the work. For a chat that continues in a session in the cloud, Get chat messages in the Claude Enterprise Compliance API includes the delegation, its result, and the files and artifacts the subagent creates or sends. The subagent's other tool calls, connector and web calls among them, are in the remote session transcript instead.

The first limit is attribution: the transcript does not mark those calls as a subagent's. The second is depth: when the subagent runs a skill or another subagent, the calls made inside it are not always returned.